**Sample postmortem: surprises after enabling web fetch on a build assistant**

*Setup.* In this illustrative case, a build assistant uses the Claude API with `claude-opus-5-6` and a client-side shell tool that runs on the team's build machine. The team added `web_fetch_20260209` so that the assistant could read web pages.

*What went wrong.* The assistant sometimes behaved as though a file on the build machine was also available in a different environment.

*Cause.* Web fetch and web search enable code execution automatically. Code execution runs in Anthropic's sandboxed container, so the assistant now had a second execution environment beside the team's shell. With two code-running options, Claude can sometimes use the wrong tool or assume that state is shared. The system prompt said nothing about the difference.

*A related gap in our handler.* The response handler assumed that every code execution call has its result in the same response. That assumption fails when Claude calls a client tool, such as the shell, alongside code execution. The API then returns the code execution call alone, and its result follows in a later response once the application has sent `tool_result` blocks for the client tools.

*Cost impact.* There was none beyond tokens. A request that includes `web_fetch_20260209` or `web_search_20260209`, or a later version of either, pays only standard input and output token costs for code execution. Requests without one of those tools are billed for execution time.

*Actions.*

1. Add system prompt instructions that spell out how the sandbox differs from the build machine.
2. Treat a code execution call without a result as pending, and return the shell's `tool_result` blocks to continue.